**Q: I assumed passing `--google-cloud-project` to `ant` would beat whatever credentials are lying around in my shell. True?**

It's the other way around. For Claude Models on Google Cloud (Anthropic managed), several Anthropic credential inputs rank above the Google Cloud settings, and any single one takes priority. They are the API key, the auth token, the profile, and the five variables for Anthropic's Workload Identity Federation. Clear them all:

```bash
unset ANTHROPIC_API_KEY ANTHROPIC_AUTH_TOKEN ANTHROPIC_PROFILE
unset ANTHROPIC_FEDERATION_RULE_ID ANTHROPIC_ORGANIZATION_ID
unset ANTHROPIC_SERVICE_ACCOUNT_ID ANTHROPIC_IDENTITY_TOKEN
unset ANTHROPIC_IDENTITY_TOKEN_FILE
```

Three flags have the same effect and must be dropped from the command line: `--profile`, `--api-key-stdin` and `--auth-token-stdin`. Afterwards, `ant auth status` should report `Google Cloud` as the active credential. Use `ant` 1.43.0 or later.